**Q: What happens if I run hookify's configure command in a project where I haven't written any rules yet?**

You get a short message pointing you to rule creation. The configure command in Anthropic's hookify plugin enables or disables rules that already exist, and it looks for them as files matching `.claude/hookify.*.local.md`. When that search finds nothing, the command tells Claude to reply:

```
No hookify rules configured yet. Use `/hookify` to create your first rule.
```

The `/hookify` command accepts explicit instructions, such as `/hookify Warn me when I use rm -rf commands`. Run without arguments, it analyzes the recent conversation to find behaviors you've corrected or been frustrated by.